**Can I save a fallback credit token and use it later?**

*We queue refused Claude API requests and retry them in a job every half hour. I figured the tokens would keep, but they all fail with the message below.*

```text
fallback_credit_token: has expired; retry without it
```

They don't keep. This 400 `invalid_request_error` means that over 5 minutes have gone by, which puts the token past its redemption window. The fix for an expired token is the one in the message: remove the token and send the retry without it. A half-hour cycle is too slow to count on for fallback credit (beta, header `fallback-credit-2026-07-01`), so retry within the 5 minutes when you want the credit.